**HTTP 403 in the Claude Platform on AWS connection test**

HTTP 403 from Claude Desktop's connection test to Claude Platform on AWS, or a message saying that outbound web identity federation is disabled, leads to two checks. First, confirm that outbound web identity federation is turned on for the AWS account, a step done once per account. Second, confirm that the IAM principal has the permissions that the provider's IAM policies require.